For a voice clip posted in Slack, what Claude reads is the transcript that Slack itself holds, and this applies when Slack has one for that clip. The behavior dates from October 14, 2026. It came in the same Claude Tag release in which Anthropic introduced a private Allow once / Deny approval card and beta support for Slack Connect channels.